Knowing which fields a privilege log must contain, how much description is needed, and whether category logs or metadata logs are accommodated requires looking up the forum's rules first. Those rules include FRCP 26(b)(5)(A) or its state equivalent, local rule variants, and the standing orders of the judge. Anthropic's claude-for-legal repository builds this lookup into the litigation-legal plugin: its privilege-log-review skill instructs Claude to finish the research, citing primary sources, before it looks at a single entry. The skill labels this stage Step 0.